# Ask an architect: "Why are there two Anthropic account IDs in my policy ticket?"

*Our resource control policy (RCP) denies `sts:*`, `s3:*`, and `kms:*` to principals outside our AWS organization. We're adopting customer-owned storage in the Enterprise Frontier Safeguards (EFS) beta, and one of our Claude Platform workspaces uses a customer-managed encryption key in AWS KMS. Which account do we allow?*

Both, for separate reasons.

Account `804820989669` is where Anthropic assumes the IAM roles you create for the bucket, after which it acts in Amazon S3 and AWS KMS as those roles. Your RCP denies AWS STS actions to outsiders, so AWS refuses that assumption regardless of the roles' trust policies. An organization with no such RCP would skip this change. Editing the bucket's KMS key policy isn't part of the job: your account administers that key, and the policy names neither Anthropic nor the roles.

Account `915198916910` is where Anthropic calls the workspace's customer-managed key. That key is distinct from the bucket's key, which is the bucket's default encryption key and encrypts what Anthropic writes there. Since your statement denies AWS KMS actions, this account has to be added too.

In the `StringNotEqualsIfExists` condition, the storage exception is the line `"aws:PrincipalAccount": "804820989669"` next to `aws:PrincipalOrgID`. A statement that already lists accounts under `aws:PrincipalAccount` gets a longer list and no second line.

That line exempts every principal in `804820989669` for all actions and resources the statement covers. Narrowing it should work, but Anthropic has seen **Test setup** in the Claude Console pass only with the account-wide form.